An operations manager at a logistics firm has an audit on the calendar and a folder of scattered notes. She wants to know whether Anthropic publishes anything that points Claude at this kind of work.

The answer is the compliance-tracking skill in the Operations plugin, kept in Anthropic's GitHub repository anthropics/knowledge-work-plugins at `operations/skills/compliance-tracking/SKILL.md`. The file instructs Claude to help track compliance requirements, prepare for audits and maintain regulatory readiness, which matches her situation. The plugin is primarily designed for Cowork, Anthropic's agentic desktop application, and also works in Claude Code. She installs it with two commands:

```bash
claude plugin marketplace add anthropics/knowledge-work-plugins
claude plugin install operations@knowledge-work-plugins
```